**I thought every connector in the Claude Science desktop app talked straight to the outside service. Is that so for the ones from my claude.ai directory too?**

Not for those. The Claude Science desktop app has two routes. Calls to connectors that Anthropic hosts, from your claude.ai connector directory, pass through Anthropic's connector service, just as they do in claude.ai. Local connectors, meaning the Featured and custom ones, call their external services directly from your computer or your own compute, bypassing Anthropic. With either kind, connector results in the conversation are included in the requests the app sends to Anthropic when Claude responds. The standalone app has closed, and Claude Science is now in Claude.